**Q: Our sandbox code authenticates to the Claude API with an access token, not an API key. So the restrictions on `limited` sandboxes in Managed Agents don't concern us, right?**

They do concern you. Claude Managed Agents (beta) restricts certain Claude API calls from `limited` cloud sandboxes, and API keys are not the only credentials affected. A credential of another type can fail on those same restricted calls. When you migrate calls out of the sandbox, treat Claude API access tokens and any other Claude credentials as part of the job: search for them, check who owns them, and list the calls that use them. An audit that covers API keys alone can miss calls that the Claude API may reject.